**Q: Our app lets people fix a typo in something they sent five messages ago, then carries on. Will that survive a move from Claude Fable 5.1 to Claude Fable 5.2?**

A: Expect a 400 error when the request includes thinking blocks that come after the corrected message. Claude Fable 5.2 and Claude Mythos 5.2 return that error for any request that fails the Claude API's prefix check, and this is one of the breaking changes from Claude Fable 5.1. The check tests whether anything before a thinking block differs from when the model wrote the block. Every earlier message is covered, along with the `system` prompt and the `tools`. Rewriting a past turn therefore invalidates the thinking blocks that follow it. Test this feature before you switch models.